**Q: Our Claude Enterprise renewal is coming up, and all I have for the CFO is one company-wide usage number. Is there anything that shows what each team gets for the money?**

Smart reports fit this need. They attach cost to the work, showing which kinds of work a team does with Claude and what each kind costs at list price. Scope a report to a team such as sales or engineering, and you can bring a per-team view of adoption, cost, and output to a renewal or budget conversation instead of a blended usage number.

Smart reports are off by default, so an Owner or Primary Owner must enable them, and each report covers up to the last 28 days. They aren't designed for, and should not be used for, evaluating individual performance or making employment decisions.